**`/diff` and raw git blob content**

The `/diff` view in Claude Code was changed in version 2.1.222, released August 4, 2026, to use raw git blob content. Diff drivers and textconv configured in the workspace are ignored. Two other views received the same change: the Remote Control workspace diff, and file-edit diffs in Claude Code on the web sessions.